**I've been estimating our ticket classifier's spend from ticket length in characters. Is there a better input for cost per classification with Claude?**

Yes. The Messages API response already reports what each call consumed. In the Anthropic Python SDK, read `message.usage`, which holds the statistics on how many input and output tokens the call used, and calculate the cost of that classification from those counts.

```python
message = client.messages.create(
    model="claude-haiku-5-5",
    max_tokens=2048,
    output_config={"effort": "low"},
    messages=[{"role": "user", "content": classification_prompt}],
)
usage = message.usage
```

Anthropic's ticket routing evaluation example does this and returns `usage` together with the summary, the predicted category and the correctness flag for every test ticket. Keep the usage from declined requests too, since some refusals are billed.